A Claude Managed Agents session can receive a perfectly clear request and still fail partway through, flailing and then giving up. A common cause is a gap found only during the run: an absent tool, credential, data mount or piece of context. Prevention happens ahead of session creation. The developer confirms that a tool or MCP server covers every action, that no MCP server lacks a vault credential, and that all referenced files are mounted and all referenced hosts can be reached. This pre-run pass is called reconciling resources.